**Which agents and sessions can Claude message, and what are they called?**

*I have several Claude Code sessions and subagents going. How do I find the right name to address one?*

Run `/list-agents`, which is also available as `/peers`. It lists the subagents, agent team teammates, and other Claude Code sessions that Claude can message, along with the name to use for each.

The command is available only in sessions where cross-session messaging is enabled, so check that first if you can't run it. Version matters for part of the output too: the rows for teammates, and the first line that shows your current session's own name, require Claude Code v2.1.239 or later.